**`notifications/resources/updated` and the `list_changed` family**

`notifications/resources/updated` tells a Model Context Protocol (MCP) client that a URI changed, and the `list_changed` notifications tell it that a list changed. SEP-3415 (created 2026-10-05), which defines the Events extension, describes these existing notifications as content-addressed and without parameters. They have no subscription arguments, no payload schema and no payload. Neither kind can therefore express a statement such as "a P1 incident was created for service X".